A woman who runs a small online candle shop already keeps her books in Finaloop, and she spends much of her working day in an AI assistant. She wonders whether the assistant can reach her books, so that she does not have to treat the two as separate places.

The Claude marketplace lists a plugin named Finaloop that addresses this. Its listing describes the purpose in one sentence: "Work with your Finaloop books and business data from your AI assistant." That covers her books and her business data held in Finaloop.

Before going further, she can open the listing at claude.com/marketplace/plugins/finaloop and check who stands behind it. The page names Finaloop as the maker, marks the plugin "Anthropic verified", and offers a "View source" link beside the label "Plugin source".